iManage Work is an entry in the Claude marketplace, found at claude.com/marketplace/plugins/imanage. Its tagline reads "Governed knowledge. AI ready." The product it presents is the iManage Work Connector for MCP, which, according to the listing, securely connects governed iManage content to Claude. The listing carries an "Add to Claude" link.